**Getting 400 `tenant_usage_keys_disabled`. Claude for Government. Do I need a new key?**

No, the code points to a tenant setting. It means that the **Tenant usage keys** setting is off for your tenant. While it is off, requests from tenant usage keys (the beta keys that read usage and estimated cost across organizations through the Analytics API) are refused, but the keys aren't revoked. To turn the setting on:

1. Open the tenant admin portal and go to **Settings > Config**.
2. Under **Admin Console**, expand **Tenant usage keys**.
3. Turn on its switch.
4. Click **Save changes**.

If the setting isn't shown there, contact your Anthropic representative.